**Q: If the merchant agent from anthropics/commerce-agents calls `stage_price_update`, the price in my store changes right then, doesn't it?**

No. In the reference merchant agent, live state stays untouched until `apply_change` runs, and `apply_change` is what performs the platform write. Every write starts as a `stage_*` tool, of which there are five:

- `stage_listing_update`
- `stage_price_update`
- `stage_inventory_action`
- `stage_promotion`
- `stage_campaign`

Each of these returns the staged record together with a note, and emits a `change_update` event. After a call to `stage_price_update`, then, the proposed price exists as a staged record, and the store keeps its current price until that change is applied.